**Channels in Claude Code**

A channel is a Model Context Protocol (MCP) server that pushes messages directly into a Claude Code session. Because the server delivers the messages itself, Claude can react to things that happen outside the session, such as CI results, monitoring alerts, or chat messages. There are two ways to get one: use a channel that is officially supported, or build a custom channel of your own.